A budget that counts only production traffic leaves out part of what matters when picking a Claude model, because development usage belongs in it too. That combined budget is one of three things to establish beforehand. The others are how fast responses have to arrive and which features the application depends on. Together they form the cost, speed, and capabilities criteria for Claude model selection.